The `notifications` field of a `notifications/subscriptions/acknowledged` message, in Model Context Protocol (MCP) version 2026-07-28, lists the notification types that the server has agreed to honor on a `subscriptions/listen` subscription. It is a subset of what the client asked for, and it contains only types that the server actually supports. If the client requested a type that the server lacks, that type is left out. For example, a server with no prompts omits `promptsListChanged` even though the client requested it.